Adaptive thinking is on for every Messages API request that Claude Opus 5.6 serves, including requests that never mention thinking. A developer doesn't need to opt in. The model, whose ID is `claude-opus-5-6`, accepts a request that omits `thinking` (`Thinking` in C# and Go) or one whose thinking type is `"adaptive"`. A request that does neither can return a 400 error, whichever model the code was originally written for.